**Q: Zoom plugin's Video SDK iOS map just points at developers.zoom.us, right?**

That is only half of it. The iOS Reference Map for the Zoom Video SDK, which belongs to the partner-built Zoom plugin for Claude in the GitHub repository anthropics/knowledge-work-plugins, lists two documentation anchors. One is on developers.zoom.us: the integration docs at https://developers.zoom.us/docs/video-sdk/ios/. The other is on a different host, marketplacefront.zoom.us, and is the API class index at https://marketplacefront.zoom.us/sdk/custom/ios/annotated.html. Someone following the map would go to the first address for documentation on integrating the Video SDK on iOS and to the second for the index of API classes.